**My coworker's MCP Inspector shows more tabs than mine. Is my install broken? Which tabs should always be there?**

Different tabs don't mean a broken install. In the MCP Inspector web client, the tab bar depends on the server you're connected to, including the capabilities it reports, so two servers can produce two different sets of tabs. Only two tabs are shown in every case. **Servers** is the server list, where you add, edit, import and connect servers and open each one's settings. **Protocol** is the JSON-RPC transcript, showing the requests, responses and notifications exchanged. Everything else appears only when the connected server meets that tab's condition.